**Q: I keep editing files in the NVIDIA OpenShell quickstart for Claude Managed Agents and can't tell when my edits take effect. What do I have to do after each kind of change?**

It depends on which of three files you touched.

An edit to the agent file, `agents/openshell-demo.md`, is applied with this command, which publishes a new agent version:

```sh
ant apply --yes .
```

For `policy.yaml`, the sandbox policy, create a new session. The `on-work.sh` script reads that file each time it creates a sandbox, so only new sandboxes pick up the edit.

A `Dockerfile` change takes two steps: restart `./start.sh`, which rebuilds the image, and then create a new session.